A bookkeeping app has a chat panel where users ask quick lookups and, occasionally, request a full reconciliation. The developer wants the Claude model to work harder only on the difficult messages, but hasn't settled how the code will recognize one.

Per-message effort on the Claude API changes effort, the amount of tokens the model spends, between user turns while keeping the cached prompt prefix. Using it requires something to decide which turns are hard, and there are two options.

One is the task type, where the application knows it. If reconciliations start from a dedicated button, the app can raise effort for that turn directly.

The other is a classifier that labels each turn, useful for free-typed messages. Its own wait and its mistakes both count. She should include the classifier's time in her latency figures and run her eval with it in place, so mislabeled turns show in the scores.